Over several years, Hana, a school librarian, has sorted her PocketSmith transactions into categories exactly the way she likes them. She would like to ask Claude about her money, but she never wants it to change anything she has arranged.

PocketSmith Complete Access, the connector in the Claude marketplace, goes further than she wants. It gives Claude full secure access to PocketSmith data, and its tools include ones that alter records, such as `create_category` and `delete_category`.

PocketSmith's listing points to an alternative: "A read-only version of this connector is also available, if you don't want Claude to ever modify your data." Read-only means the data can be looked at but not changed. Hana should therefore connect the read-only version instead of PocketSmith Complete Access.